# Worked Example: Reading Latency and Packet Loss in a Zoom Windows App

A developer wants measured figures about a meeting's connection. The Zoom plugin in Anthropic's knowledge-work-plugins repository (`partner-built/zoom-plugin`) covers this in its Meeting SDK for Windows example on service quality monitoring, whose purpose is to track video, audio and screen sharing quality, spot network issues and notify users of unstable conditions, under either Default UI or Custom UI.

Detailed statistics such as latency and packet loss come from the setting service, `ISettingService`. The developer creates it with `CreateSettingService`, then calls `GetStatisticSettings()` on it to obtain an `IStatisticSettingContext*`. Both pointers are checked for null before use.

```cpp
ISettingService* settingService = nullptr;
CreateSettingService(&settingService);

if (settingService) {
    IStatisticSettingContext* statsSettings = settingService->GetStatisticSettings();

    if (statsSettings) {
        ASVSessionStatisticInfo videoInfo;
        statsSettings->QueryVideoStatisticInfo(videoInfo);
        std::cout << "Video latency: " << videoInfo.latency << "ms" << std::endl;
        std::cout << "Video packet loss: " << videoInfo.packetLossAvg << "%" << std::endl;

        ASVSessionStatisticInfo audioInfo;
        statsSettings->QueryAudioStatisticInfo(audioInfo);
        std::cout << "Audio latency: " << audioInfo.latency << "ms" << std::endl;

        ASVSessionStatisticInfo shareInfo;
        statsSettings->QueryShareStatisticInfo(shareInfo);
        std::cout << "Share latency: " << shareInfo.latency << "ms" << std::endl;
    }
}
```

The statistics context has one query per medium: `QueryVideoStatisticInfo`, `QueryAudioStatisticInfo` and `QueryShareStatisticInfo`. In the plugin's example, the caller declares an `ASVSessionStatisticInfo` struct, passes it in, and reads the fields after the call has filled it. Two fields are used. `latency` is printed in milliseconds for all three media, and `packetLossAvg` is printed as a percentage for video.